Daisuke's metrics backend lets him filter only on what is attached to individual data points. It doesn't index resource attributes, the labels that describe where telemetry came from. He is about to write a collector step that copies his environment label onto each point by hand.

That step isn't needed for labels defined on the Claude apps gateway. When `telemetry.resource_attributes` is set in `gateway.yaml`, Claude Code also places each label on every metric data point. A label such as `deployment.environment.name: prod` is therefore available as a metrics filter even in a backend like his.

If he later prefers not to have the labels repeated on data points, Claude Code's metrics cardinality control turns the copy off. The labels apply only when `telemetry.forward_to` and `listen.public_url` are set, and the key needs Claude Code v2.1.281 or later on every gateway replica.